A recruiting firm's first internal tool signs users in from Claude without trouble. The developer is now adding a second, a candidate-search server that uses the same private login service, and wants to avoid a broken sign-in.

On this Claude Enterprise MCP tunnel, the login service is an OAuth authorization server inside the network. It already has a route, meaning a named mapping that gives it a hostname on the tunnel domain, and it has split metadata. One check remains for this MCP server.

He opens the candidate-search server's `/.well-known/oauth-protected-resource` document and reads `authorization_servers`. It must list the hostname of the authorization server's route, or sign-in can fail.

If the hostname is there, an Owner adds the custom connector with the standard steps, leaving **Tunnel OAuth configuration** off. If it is missing, he edits that document as step 4 of the Publish split metadata procedure shows.